`x-ads-audience-review` is the skill for reviewing audiences in X Ads - Automations.app, a Claude marketplace plugin containing 12 read-only skills for X Ads (Twitter Ads). Its instruction on testing has two parts. Claude is to define a baseline, and it is to test one targeting lever at a time, meaning a single targeting setting changes in each test.